# Questions and answers: the Auto mode classifier in Claude Desktop on 3P

The Auto mode safety classifier reviews Claude's actions and blocks the risky ones.

**Does it act outside Auto mode?**
Yes. While Auto mode is available, it decides shell commands in Plan mode too. With Claude Desktop 20.12914.0 or later, in Code sessions in Plan mode, it also decides calls to tools of your MCP servers and built-in connectors that the server marks as read-only. An allowed call runs without a question to the user, unless your configuration sets the tool to `ask`.

**Do a user's own `autoMode` entries count?**
In local Code sessions, entries in `~/.claude/settings.json` are read, and `/auto-mode-setup` drafts them. Tasks skip that file and get no `autoMode` entries from server-managed settings. Both session types read the Claude Code managed settings on the device, though in local Code sessions server-managed settings or a Claude apps gateway's `code` settings can take priority.

**What if a managed-settings `autoMode` list leaves out `"$defaults"`?**
In tasks and local Code sessions, your lists combine with Claude Desktop's `environment`, `allow` and `soft_deny` lists, which start with `"$defaults"`. A `soft_deny` list therefore keeps the built-in rules. A `hard_deny` list can replace them. An `allow` or `environment` list with entries loses the built-in ones but keeps Claude Desktop's own entries. Before Claude Desktop 6.6395.0, the built-in `environment` entries were restored.

**How can I see which entries the CLI reads?**
Run `claude auto-mode config` in a terminal on a device with the Claude Code CLI. Your entries appear among the built-in rules, together with any from `~/.claude/settings.json`. Entries that Claude Desktop adds to tasks and local Code sessions aren't shown.